A recipe platform is adding two helpers to its lead agent. One pulls ingredient lists out of many cooking blogs. The other reads reader comments and weighs which suggested substitutions sound credible. The developer has to pick a model for each. In a Claude Managed Agents (beta) multiagent session, reading-heavy workers in the coordinator's roster (the agents it can delegate to) belong on a smaller current-generation model, and there are two recommended choices.

Claude Haiku 5.5, set with `model="claude-haiku-5-5"` in the Python SDK's `client.beta.agents.create(...)`, is the choice for searching, reading and extracting, which describes the ingredient helper. Claude Sonnet 5.6 is the choice when the worker needs more judgment, as the comment reviewer does. Each worker is created as its own agent with its own model, so the two can differ while the large coordinator model handles planning, checking and synthesis.